Getting people at a firm to use AI, and making the adoption stick, is the goal of the "Deployment" item in the Claude Marketplace listing for Hebbia, a financial services AI platform. Help with rolling out AI and with managing the change comes from a group at the vendor, called Hebbia's AI Strategy team.